**No error is not proof of attribution on Amazon Bedrock**

Testing an Amazon Bedrock integration by watching for failures won't reliably show whether Claude requests are being attributed to end customers. A user profile ID sent to the wrong place goes unread, and an error isn't guaranteed. The wrong place on Bedrock is the `anthropic-user-profile-id` header: a request with the ID only there isn't attributed. Because the Claude API's SDK client writes the ID to that header, avoid that client for Bedrock.